**Create Plugin with cURL**

Create Plugin (`POST /v1/organizations/plugins`) takes a `multipart/form-data` upload in which every file part is named `files[]`; a part named plain `files` is not read. The credential must be an Admin API key with the `write:plugins` scope, and the organization must be a Claude Enterprise one.

```bash
curl https://api.anthropic.com/v1/organizations/plugins \
    -H 'Content-Type: multipart/form-data' \
    -H 'anthropic-version: 2026-10-21' \
    -H "Authorization: Bearer $ANTHROPIC_API_KEY" \
    -F 'files[]=@/path/to/file'
```